When text goes from Claude directly onto a customer's screen, there is no editor to catch a stray blank or an unwanted detail. A weather app that pushes Claude's words as a 7 AM lock-screen notification works this way. Because nobody checks the message first, the developer must do that work in advance by telling Claude the reply's destination, its appearance, and what it should omit. The place for all of that information is the prompt the app sends through Claude Platform.